**When the finished block arrives during streaming**

Code that combines streamed chunks with finished content has to know which comes first. In the Claude Agent SDK with partial messages on, a block's chunks stream in as `content_block_delta` events, and the whole block then follows as a complete `AssistantMessage`. Only after that does the stream send the closing event for the block. A handler for that closing event, `content_block_stop`, therefore runs later than the handler for the block's `AssistantMessage`.